To rename a resource type in the Anthropic Terraform provider without a blocking finding, a pull request adds `MoveState`. To change an attribute's type, shape or name, it bumps the schema `Version` and adds a `StateUpgrader`. The migration has to ship in that same pull request, and its goal is that resources created with the base-branch provider keep planning, applying and destroying with the changed one. Because neither data sources nor the provider block hold state that could be migrated, they never qualify. The repository's REVIEW.md names this exception "A break that comes with a state migration".